Wasted paid traffic can show up in Google Analytics 4 (GA4) as paid sessions with low engagement or without key events, as bursts that look like bots, or as campaigns that GA4 cannot name. One skill for Claude searches for these patterns, sorting paid sessions by source, medium, campaign and landing page. It is ga4-paid-traffic-quality, part of the plugin Google Analytics Skills by PaidSync.ai.